# Worked example: a desktop cleanup that stalls in Claude Desktop

Dana uses Claude Desktop on macOS with the Filesystem Server, a local Model Context Protocol (MCP) server that she configured for her Desktop and Downloads folders. Earlier requests went well. Asking which work-related files were in her downloads folder had Claude scan it and identify the work documents, and asking for a poem saved to the desktop produced a new text file there.

Today she types: "Please organize all images on my desktop into a new folder called 'Images'". The expected outcome is that Claude creates the folder and moves the image files into it. Claude asks for approval first, as it does ahead of every file system operation. Dana reads the proposed action carefully, knowing that denying it is always an option, and approves.

Claude attempts the tool call, yet it fails silently. Dana follows the three steps for this situation.

First she checks Claude's logs for errors, with a command that prints recent entries and follows new ones:

```bash
tail -n 20 -f ~/Library/Logs/Claude/mcp*.log
```

A Linux user would run the equivalent:

```bash
tail -n 20 -f ~/.config/Claude/logs/mcp*.log
```

On Windows, the PowerShell command below would show recent logs only, without following:

```powershell
type "$env:AppData\Claude\logs\mcp*.log"
```

Second, she verifies that the server builds and runs without errors. Third, she restarts Claude Desktop and sends the request again, keeping the `tail` command open so that new log lines appear while Claude works.